An agent in a cobrowse session sees the customer's browser, and some fields on that page can be kept out of view by replacing them with asterisks on the agent's side. The Zoom Cobrowse SDK calls this data masking and configures it with an object holding `maskType`, `maskCssSelectors` and `maskHTMLAttributes`. That object is the `piiMask` entry of the SDK settings, shown here with the example values from the Zoom plugin's get-started guide:

```javascript
piiMask: {
  maskType: 'custom_input',
  maskCssSelectors: '.sensitive-field, #ssn, #credit-card',
  maskHTMLAttributes: 'data-sensitive=true'
}
```